**One beta string for all of Claude Managed Agents, or several? I'm configuring a gateway that injects headers by route.**

There are two values, and the resource decides which one a request carries.

Agents, environments, sessions, vaults, deployments and deployment runs take:

```
anthropic-beta: managed-agents-2026-04-01
```

Memory stores take a value of their own:

```
anthropic-beta: agent-memory-2026-07-22
```

Have the gateway treat these as alternatives. The memory value replaces the general one on memory store routes, and a memory store request that arrives with both headers is rejected with a 400. A rule that stamps `managed-agents-2026-04-01` on all traffic and then appends the memory value for memory routes will therefore break exactly those routes.